The "show your working" panel of a fantasy-football analyst is sometimes blank. The Go backend gives Claude both web search and code execution, and its type switch has a single case for code output, `BashCodeExecutionToolResultBlock`.

A second block type is slipping past. When another tool in the request lists code execution in its `AllowedCallers`, the output can arrive as a `CodeExecutionToolResultBlock`. Web search does this by default from `web_search_20260209` onward, so no setting of the developer's has to be involved. The fix in the Anthropic Go SDK is to handle both:

```go
switch b := block.AsAny().(type) {
case anthropic.BashCodeExecutionToolResultBlock:
    fmt.Println("bash result type:", b.Content.Type)
case anthropic.CodeExecutionToolResultBlock:
    fmt.Println("code result type:", b.Content.Type)
}
```

The second type has the same `Content.Stderr` and `Content.ReturnCode`, and has `Content.Stdout` unless the result is encrypted.